Mariam maintains an internal script, written by a colleague who has since left, that prints a long secret string whenever someone needs to bring a tunnel back online. She has to decide whether the script deserves more investment, and first she needs to know what it calls.

The script uses Reveal Tunnel Token in the Claude Admin API: `POST /v1/organizations/tunnels/{tunnel_id}/reveal_token`. Given the ID of an MCP tunnel, it returns that tunnel's current connection token, which is the string her team has been copying.

Mariam should not build further on it. The endpoint is deprecated and will be removed after a migration window. Its successor is `/v1/tunnels` on the Claude API, so her time is better spent planning that move than polishing the old call.